**Q: On Windows, Claude Code's auto mode acts as if I have uncommitted work even when everything is committed. I use the `git` from MSYS2, if that matters.**

It matters. Claude Code 2.1.349 (December 16, 2026) changed auto mode on Windows to assume you have uncommitted work when `git` comes from Cygwin or MSYS2. With either of those, auto mode makes that assumption instead of checking, which is why a clean repository makes no difference for you. To let auto mode check, put Git for Windows first on your `PATH`, ahead of the MSYS2 or Cygwin `git`. The change was specific to Windows.